**Worked example: naming the workspace when deleting a file on AWS and on Google Cloud**

A team runs Claude on two clouds and needs a delete command for each. The underlying operation is the Claude API's Delete File endpoint, an HTTP `DELETE` to `/v1/files/{file_id}`. That endpoint lists two optional string headers, `anthropic-version` and `anthropic-workspace-id`. The two commands below both send the first header, but they identify the workspace in different places.

**Claude Platform on AWS: workspace in a header.**

```bash
curl https://aws-external-anthropic.$AWS_REGION.api.aws/v1/files/$FILE_ID \
    -X DELETE \
    -H 'anthropic-version: 2026-10-21' \
    --aws-sigv4 "aws:amz:$AWS_REGION:aws-external-anthropic" \
    --user "$AWS_ACCESS_KEY_ID:$AWS_SECRET_ACCESS_KEY" \
    -H "x-amz-security-token: $AWS_SESSION_TOKEN" \
    -H "anthropic-workspace-id: $ANTHROPIC_AWS_WORKSPACE_ID"
```

The region appears twice, in the host name and in the `--aws-sigv4` value that signs the request with AWS SigV4. The access key ID and secret go to `--user`, the session token goes in `x-amz-security-token`, and `anthropic-workspace-id` carries the workspace.

**Google Cloud (Anthropic managed): workspace in the URL.**

```bash
curl https://claude.googleapis.com/v1/projects/$ANTHROPIC_GOOGLE_CLOUD_PROJECT/locations/global/workspaces/$ANTHROPIC_GOOGLE_CLOUD_WORKSPACE_ID/invoke/v1/files/$FILE_ID \
    -X DELETE \
    -H 'anthropic-version: 2026-10-21' \
    -H "Authorization: Bearer $(gcloud auth application-default print-access-token)"
```

This command sends no `anthropic-workspace-id` header. The project follows `projects/`, the location is `global`, the workspace follows `workspaces/`, and `/invoke` precedes the usual `/v1/files/$FILE_ID`. For authentication, the shell runs `gcloud auth application-default print-access-token` and places the printed token after `Bearer`.

The team sets `FILE_ID` to the ID of the file to remove on the platform in question and runs the matching command.